NumbersGame MCP gives Claude a search function over QuickBooks Online and Xero books. Its Claude marketplace listing names nine kinds of records that can be searched: invoices, bills, journal entries, purchases, deposits, customers, vendors, items and accounts. The search works "by any field the ledger will filter on," so the usable fields are the ones that the connected ledger itself supports as filters.